**An agent reference without `version` doesn't mean "latest"**

A reference that has `id` but no `version` stays put in the Anthropic Terraform provider. An `anthropic_beta_deployment` configured that way remains on its version when the agent gets a new one. A `predefined_agents` entry such as the one below also remains, with two exceptions: it takes the latest version when first applied, and again whenever its position in the list changes, for instance when an entry above it is added or removed.

```hcl
{ agent = { id = anthropic_beta_agent.researcher.id } }
```